Tightening how an agent's work is graded is the cheaper kind of change in Claude Managed Agents. The user edits the outcome rubric and kicks off another run, and the agent stays on the same version. Altering what the agent is told or what it can use, meaning its prompt or tools, is handled as an agent update and produces a new agent version. The design notes for the launch-your-agent skill sum this up as iteration that is "cheap & version-safe."